With the Usage and Cost Analytics API, a Claude Platform developer can track usage and costs by inference geo. Inference geo is the data residency setting for where model inference runs, with the values `"us"` and `"global"`. The split matters for cost, since on Claude 4.6 and later models `inference_geo: "us"` is priced at 1.1x the standard rate across all token categories, while `"global"` uses standard pricing.